# Questions and answers: moving from the Claude Code CLI to the Python Agent SDK

**What does a reusable reviewer persona look like?**
It is an output style, a markdown file of instructions for Claude's role, tone, and output format. Stored at `~/.claude/output-styles/code-reviewer.md`, it is available across projects. Between two `---` lines it sets `name: Code Reviewer`, `description: Thorough code review assistant`, and `keep-coding-instructions: true`. The prompt follows: "You are an expert code reviewer." and steps for checking bugs and security issues, evaluating performance, suggesting improvements, and rating code quality from 1 to 10.

**How do I turn a style on in the terminal?**
Run `/config` and select one, or type `/output-style <style>`, as in `/output-style concise`. The `/output-style` command needs Claude Code v2.1.269 or later.

**How is a style chosen from Python?**
The Claude Agent SDK for Python sets `outputStyle` through its `settings` option. Supply either a JSON string like `'{"outputStyle": "Explanatory"}'` or the path of a settings file that sets the key. Output styles are loaded when the options include `setting_sources=["user"]` or `setting_sources=["project"]`.

**How does my script get the CLI's coding prompt plus my project's CLAUDE.md instructions?**
Select the `claude_code` preset and enable the project setting source:

```python
import asyncio

from claude_agent_sdk import query, ClaudeAgentOptions

messages = []


async def main():
    async for message in query(
        prompt="Add a new React component for user profiles",
        options=ClaudeAgentOptions(
            system_prompt={"type": "preset", "preset": "claude_code"},
            setting_sources=["project"],
        ),
    ):
        messages.append(message)


asyncio.run(main())
```